**Four SDKs, one bearer token: a reference sheet for Claude on Amazon Bedrock**

A bearer token authenticates to Amazon Bedrock in place of AWS credentials, so a team can call Claude without managing IAM roles or account-level permissions. The snippets below show how Anthropic's Java, PHP, Ruby and Rust SDKs each accept a token for the `bedrock-runtime` endpoint in `us-west-2`.

Java attaches the token to a backend object. When `AWS_BEARER_TOKEN_BEDROCK` is set in the environment, `BedrockBackend.fromEnv()` can serve as the backend instead.

```java
AnthropicClient client = AnthropicOkHttpClient.builder()
    .backend(BedrockBackend.builder()
        .apiKey("your-bearer-token")
        .region(Region.US_WEST_2)
        .build())
    .build();
```

PHP has a dedicated factory method whose arguments are the token and then the region. Requests go out through `$client->messages->create(...)`.

```php
use Anthropic\Bedrock;

$client = Bedrock\Client::withApiKey('your-bearer-token', 'us-west-2');
```

Ruby uses keyword arguments on the constructor, and `client.messages.create` then takes a model ID such as `us.anthropic.claude-opus-4-6-v1`.

```ruby
client = Anthropic::BedrockClient.new(
  api_key: "your-bearer-token",
  aws_region: "us-west-2"
)
```

Rust wraps the token in `bedrock::Auth::ApiKey`. The `default_header` line is required for models numbered 4.6 or lower.

```rust
let client = bedrock::ClientBuilder::from_env()
    .auth(bedrock::Auth::ApiKey("your-bearer-token".into()))
    .region("us-west-2")
    .default_header("anthropic-version", "bedrock-2023-05-31")
    .build()?;
```

All four languages name the token an API key: `apiKey` in Java, `withApiKey` in PHP, `api_key` in Ruby and `ApiKey` in Rust.

A version warning applies whenever the model is numbered 4.6 or lower. The latest SDK sends API version `2026-10-21` by default, those models don't support it on Bedrock, and requests that send it can return a 400 error. Keep the SDK on the version already in use, and pin it so that a later install doesn't upgrade it.